`contact_center_region:read:admin` and `contact_center_region:write:admin` are the two classic Zoom OAuth scopes for Zoom Contact Center regions. The read scope views all contact center region information through Get a region, List regions and List a region's users. The write scope manages all contact center region information through Create a region, Update a region, Delete a region and Assign users to a region. The Zoom plugin in the anthropics/knowledge-work-plugins repository records both in its OAuth reference, `classic-scopes.md`.